Checkmarx Fusion is a hybrid code security engine from Checkmarx, an application security platform, and Claude powers the reasoning behind it. According to the Checkmarx listing on the Claude Marketplace, Claude plays the same role in two agents: Triage Assist, the prioritization agent, and Remediation Assist, the fix agent.